**Q: I hooked our lab workstation up to Claude Science last week, and today it isn't in the list. A colleague's server shows up but has stopped responding. What should we try?**

Both problems have the same first fix. In Claude Science (beta), a server, lab machine, or cluster that you connect is called your own compute. If such a machine is missing from the list or stops responding, run the **Add compute** command on that machine again.

Then check the sign-in on the machine. It has to use the same Claude account and the same organization. If it's signed in to a different account, add `--switch-account` to the end of the **Add compute** command, because signing out of Claude Code doesn't change the account.